**Where `modelPricing` rates apply**

The rates set in `modelPricing`, the managed Claude Code setting (v2.1.242 or later) for reporting spend at contracted prices, are used in several places. Claude Code applies them in the `/usage` command, the status line, the Agent SDK's `total_cost_usd` value, the `--max-budget-usd` limit, and the OpenTelemetry cost metric and events. Each of these then reflects your organization's rates instead of list price.